**Why does the Claude API return only 20 Workspace members?**

*So I finally got my call to List Workspace Members working, which was exciting, but I'm getting back exactly 20 people and I know our Workspace has way more than that. Did I break something?*

Your call is fine. Twenty is the default page size. The optional `limit` query parameter on List Workspace Members sets the number of items per page. It is `20` when you leave it out, and it accepts values from `1` to `1000`. To get larger pages, set it yourself:

```bash
curl "https://api.anthropic.com/v1/organizations/workspaces/$WORKSPACE_ID/members?limit=1000" \
    -H 'anthropic-version: 2026-10-21' \
    -H "Authorization: Bearer $ANTHROPIC_API_KEY"
```

A page tops out at `1000` items, so a longer member list still needs the `after_id` cursor to reach the rest.